An audit of single sign-on (SSO) changes uses the `activity_types[]` filter on the Compliance API endpoint `GET /v1/compliance/activities`. For setup and the on/off switch, pass `org_sso_add_initiated` and `org_sso_toggled`. Connection activation, deactivation and deletion are `org_sso_connection_activated`, `org_sso_connection_deactivated` and `org_sso_connection_deleted`. Group role mapping updates are `org_sso_group_role_mappings_updated`, a provisioning mode change is `org_sso_provisioning_mode_changed`, and toggling the SCIM-provisioned welcome email is `org_sso_scim_welcome_email_toggled`. Seat tier changes are `org_sso_seat_tier_assignment_toggled` and `org_sso_seat_tier_mappings_updated`.

```
GET /v1/compliance/activities?activity_types[]=org_sso_toggled
```